Every keystroke pause in a C# code-review plugin triggers a quick suggestion from Claude, and the author wants those calls to give up sooner than the plugin's full-file reviews. His workaround is to construct a second client each time a suggestion is requested.

The Anthropic C# SDK offers `WithOptions` for this. Available on any client or service, it applies a modified configuration temporarily while reusing the same connection and thread pools:

```csharp
using System;

var message = await client
    .WithOptions(options =>
        options with { Timeout = TimeSpan.FromSeconds(42) }
    )
    .Messages.Create(parameters);
```

Here `client` is the plugin's existing `AnthropicClient` and `parameters` is a `MessageCreateParams` object. The method leaves the original client or service unaffected, so the full-file reviews that run through `client` keep their own settings and nothing has to be reset afterward. The author picks whatever number of seconds suits his suggestions.